**Fallback with Resumable Messages**

Fallback lets another model take over a turn that was refused, and it is available with Resumable Messages. That Claude API feature, in beta under the header `resumption-2026-10-08`, continues unfinished turns with a resumption token. One related token needs care: a fallback credit token comes from a request made without Resumable Messages, so its retry must also be sent without `resumption`. A request that enables Resumable Messages and carries a fallback credit token but no resumption token gets a 400 `invalid_request_error` with the code `resumption_token_required` in `error.details.error_code`.